Telecommunications, banking and consumer commerce were the three industries set side by side when leaders from NTT, Mizuho and Mercari discussed what it looks like to build AI native. The comparison across those sectors was the subject of a conversation on the Founder stage at Code with Claude, listed on the agenda as "Building AI-native across industries with NTT, Mizuho and Mercari".